`std::map<IZoomVideoSDKShareAction*, bool> subscribedShares_` is the tracking structure that the Zoom plugin's screen share guide shows for the Zoom Video SDK for Windows. Its key is the share action, the object that stands for one share stream, so each simultaneous share gets its own entry. The guide lists not tracking by ShareAction as the cause of multiple shares not being handled, and a map keyed by `IZoomVideoSDKShareAction*` as the solution.

```cpp
std::map<IZoomVideoSDKShareAction*, bool> subscribedShares_;

// Subscribe
subscribedShares_[pShareAction] = true;
```